**Q: What is /plugin-dev:create-plugin? I noticed it in Anthropic's plugin repo.**

It is a guided workflow command in the plugin-dev toolkit, which lives in the anthropics/claude-plugins-official GitHub repository. When you run `/plugin-dev:create-plugin`, it instructs Claude to walk you through building a complete Claude Code plugin end to end, from the initial concept to a tested implementation. The approach is systematic and ordered: understand the requirements, design the components, clarify the details, implement following best practices, validate, and test. The command's own description calls it a "Guided end-to-end plugin creation workflow with component design, implementation, and validation".